When Anthropic has verified the identity of a plugin's developer, the Claude marketplace describes the plugin as verified and displays the developer tier "Verified" on its listing. One plugin carrying that tier is filed under Finance and Finances and runs 50 portfolio-analytics functions on the pyvar.com API. Its name is Pyvar Portfolio Analytics.